At an interior-design rendering service, the architecture diagram shows one Claude organization holding a "clients" workspace and a "staff" workspace. The team believes that this keeps the two kinds of use apart well enough.

It doesn't satisfy Enterprise Frontier Safeguards (EFS). A company offering EFS to customers on Claude Platform keeps customers' traffic in one organization and its internal use of Claude in a second organization. Dividing a single organization into workspaces isn't enough.

The Verification Portal (portal.anthropic.com) can help: the setup steps on its **Enterprise Frontier Safeguards** card can create the internal organization or link an existing one. That link can't be undone, so the admin decides beforehand which organization is the internal one. Before accepting the EFS terms, the admin also reads what can block EFS for the internal organization.